For a marathon organizer's runner-email tool, a developer is writing the runbook entry for failed sign-ins and wants to tell volunteers whether to read the logs or open the Claude Console.

The HTTP status decides it. `POST /v1/oauth/token`, the Workload Identity Federation (WIF) endpoint that exchanges an identity provider's JWT for a short-lived Claude API token, returns the standard API error shape in two families:

- `400 invalid_request_error`: read the response message, which names the problem directly. Anthropic rejects these requests before it confirms the federation rule's organization, so they leave no entry in the authentication history.
- `401 authentication_error`: the assertion (the JWT) was denied. The message is always `Authentication failed`, and the deny reason is recorded in the Console's authentication history.

The runbook should send `400` cases to the logged response and `401` cases to the history page.